**Q: How does Anthropic know which Claude Code session a check from the self-hosted Agent Proxy belongs to? Is a credential sent along?**

Yes, each check carries the session's credential. A check is the description of a request that the proxy sends to Anthropic before forwarding it. The session presents a credential that Anthropic issued to it as `Proxy-Authorization`, and the proxy removes that header and sends the credential in a separate field of the check.

One substitution applies. When the session's credential works only through the proxy, the check carries the Anthropic token that the proxy keeps for it instead. Anthropic tokens are the runner and session tokens that the Anthropic API accepts directly.